**CircleCI MCP Server as a config helper**

The CircleCI MCP Server, which CircleCI hosts remotely to connect Claude with a user's CI/CD pipelines, can act as a config helper. In that role it assists with validating and troubleshooting a project's `.circleci/config.yml` setup. The server's tool list on the Claude marketplace includes a tool named `validate_config`, one of 24 tools in all.